"Counting fins… Consulting the snails…" An aquarium stocking advisor rotates canned jokes on a timer while Claude works out which fish can share a tank. Responses already stream, but no text appears during the long reasoning. The developer wants an honest line about the current step and has no wish to show hobbyists the reasoning itself.

This is the case that thinking titles are meant for. A thinking title is a short status line, streamed while Claude thinks, that says what Claude is working on. Titles fit when an app streams its responses, its users would otherwise wait with no text, and a status line is wanted instead of the reasoning.

The feature is a beta on the Messages API for Claude 4 and later models. Stream the request, set `thinking.display` to `"titles"`, and send the `thinking-display-titles-2026-12-01` beta with each request.